**I'm new to Zoom development and want my app to post in Team Chat. What do I have to set up before writing any OAuth code?**

The Team Chat OAuth setup example in the Zoom plugin for Claude (part of the anthropics/knowledge-work-plugins repository) lists three things for the Zoom Team Chat API. The app type is General App (OAuth). The redirect URL is your app's callback URL, the address where Zoom delivers the authorization `code`. Then come the scopes, the permissions that the app requests. The example names two as typical:

- `chat_message:write`
- `chat_channel:read`

It labels these scopes "typical", so treat them as the usual pair for this API.